Twenty-four at a time per session, sub-agents included, plus no more than 12 that have already waited past their event's timeout: these are the limits that Claude Code 2.1.312 placed on prompt and agent hooks. One second became the effective minimum in the same change, because Claude Code now treats a `timeout` shorter than 1 second as exactly 1 second for these hooks.